Because a hold notice goes out to custodians as an external deliverable, it should bear the attorney-client marking from the template, which in the default version reads `[PRIVILEGED & CONFIDENTIAL — ATTORNEY-CLIENT COMMUNICATION]`. It should not bear `PRIVILEGED & CONFIDENTIAL — ATTORNEY WORK PRODUCT — PREPARED AT THE DIRECTION OF COUNSEL`. Which marking is right still has to be confirmed for the jurisdiction and matter at hand. This instruction comes from the `/legal-hold` skill in the Litigation Counsel plugin (`litigation-legal`) of anthropics/claude-for-legal.